Claude Tag API endpoints for a Claude Tag Bundle's service credentials and for its allowed or blocked domains were added on December 22, 2026. They launched in beta for Claude Enterprise organizations, and each request needs the beta header `experimental-claude-tag-2026-10-21`. Enterprise Admin API keys that already exist and hold the `write:claude_tag` scope are able to make these credential and domain changes.